A hospital pharmacist, Devendra, is reviewing a draft migraine trial and asks who will stock the backup pills, and when patients may take them. The NIH/FDA protocol template bundled with the clinical-trial-protocol skill in Anthropic's anthropics/healthcare repository offers customizable example text for Section 6.5.1 Rescue Medicine, with angle brackets marking details to insert:

"The study site <will/will not> supply <specify type> rescue medication that will be <provided by the sponsor/obtained locally>. The following rescue medications may be used <specify name(s)>."

On timing, the example says that although use is allowable <at any time during the study>, it should be delayed, if possible, for at least <insert timeframe> following administration of the study intervention, meaning the drug, biologic or device being tested. It also requires a record of the date and time of administration, plus the rescue medication's name and dosage regimen.